**Q: My script breaks when it adds `cache_creation` to a running count in a Claude usage report. Also, where are web searches hiding?**

In Messages Usage API results (Usage & Cost Admin API), `cache_creation` is an object rather than a number. It holds `ephemeral_1h_input_tokens` and `ephemeral_5m_input_tokens`, and you add the two to get total cache creation tokens, meaning tokens cached for reuse. Web search counts are nested too, at `server_tool_use.web_search_requests`.

This Python handles one `result` from a bucket's `results` list:

```python
cache_creation = result.get("cache_creation", {})
total_cache_creation = cache_creation.get(
    "ephemeral_1h_input_tokens", 0
) + cache_creation.get("ephemeral_5m_input_tokens", 0)

server_tools = result.get("server_tool_use", {})
web_searches = server_tools.get("web_search_requests", 0)
```

The `.get` defaults keep the code working when a field is absent.